**Q: `claude plugin update` accepts `--scope managed`. So I can install a plugin there too, right?**

No. In Claude Code, `managed` is the single plugin scope that works for updating but not for installing. The `--scope` flag on the `claude plugin` shell subcommands takes `user`, `project`, or `local`, and `update` accepts `managed` in addition to those three.

If a plugin is already installed at managed scope, you can bring it up to the latest version that its marketplace offers:

```bash
claude plugin update formatter@my-marketplace --scope managed
```

The updated version loads in your next Claude Code session, or after you run `/reload-plugins` in one that is already running.